**Giving Claude background and a tone for a set of chats**

To have Claude answer in a more formal tone, or respond as someone in a particular role or industry would, across a group of related chats, a user can write project instructions in a classic Claude project. To supply the background those chats rely on, such as code, text, documents, or other files, the user uploads them to the project's knowledge base, which Claude draws on for chats inside that project. Classic refers to the earlier version of projects rather than the new version in beta.